**The Activity Feed indexes within about a minute, so bumping `created_at.gte` to my last run time should be safe for attestation events, right?**

Not for these. One minute is the Compliance API Activity Feed's usual indexing lag, but any Security posture activity (`org_security_control_attestation_updated`) can become queryable later than that, carrying a `created_at` that is already in the past.

Suppose an activity stamped 15:04 only becomes queryable after your job has moved `created_at.gte` to 15:10. Every later request starts past it, and you never see it. A cursor that only moves forward has the same blind spot.

Instead, have every run read a fixed look-back window of 4 hours and drop the activities whose `id` you already stored. A daily re-read covering 15 days catches even later arrivals.